**Where an override for a single browser member goes**

An override for one browser member in the beta Claude Messages API sits under a key that matches the member's name. Overrides for `javascript_exec` go under `javascript_exec`, and the pattern repeats for `key`, `hover`, `hold_key`, `get_page_text`, `form_input`, `find`, `file_upload`, `double_click`, `close_tab` and `type`. That list is not exhaustive, since members such as `left_click` and `navigate` have keys too. All of these keys can be omitted or set to null, and they belong to the `configs` object of the `browser_toolset_20260801` entry.

```json
{
  "type": "browser_toolset_20260801",
  "configs": {"find": null, "close_tab": null}
}
```